Many end customers can sit behind one Claude API organization, as happens with a gateway, a multi-customer platform or resold API access. For a safety enforcement action to be able to land on a single customer and not on the entire organization, Claude Platform has to know whose requests are whose. The operator supplies that by registering the customer once and marking the customer's traffic with the resulting profile. Unmarked requests belong to no customer. The feature is called user profiles, and its endpoints are at `/v1/user_profiles`.